**I'm new to streaming. If I ask Claude for schema-shaped JSON and stream it, does the text trickle in like a normal chat reply?**

Not quite. JSON outputs, which you request on the Claude API by sending a schema in `output_config.format`, stream one key and its value at a time. For a contact record, you'd get the name with its value, then the email with its value, and so on.

Long strings are where you see finer pieces. Once a long string value passes its first 200 bytes, the remainder usually streams word by word. That's the usual behavior and has exceptions: on Amazon Bedrock and on Claude Models on Google Cloud (Google managed), any long string can arrive all at once, and so can a string with `enum`, `const`, `format`, or `pattern`.